**Q: Leaving out the `thinking` parameter in a Claude API request means no thinking. Still true?**

Only for some models. With the parameter omitted, thinking is on for Claude 5 and later models and for Claude Mythos Preview. For every other model, omitting it leaves thinking off. In the C# and Go SDKs the parameter is spelled `Thinking`, and the same rule applies. Don't assume you can always switch thinking off, either: whether that's possible, and at which effort levels, depends on the model, so check for the specific model you're calling.